# Post-incident review: a tool-calling agent and four wrong assumptions

An agent streamed tool-using requests to `claude-sonnet-5-6` on the Claude API with server-side fallback (beta `server-side-fallback-2026-07-01`), which retries a refused request on another model. During a busy afternoon the team logged four problems.

**1. Overload errors reached users.** The client had no retry logic because the team expected `fallbacks` to absorb failures. A fallback is triggered only by a refusal from a safety classifier. Rate limit and overload errors come back as errors. *Action: the client now retries them.*

**2. Some refusals named a model in `recommended_model`.** The engineers read `stop_details` and `usage.iterations` and found the field populated. It means that the named model was rate limited or overloaded. *Action: the client sends the request directly to that model, and the team is raising that model's rate limits.*

**3. A few streams ended in a refusal with no second attempt.** In each one, a tool-use block was still open when the refusal arrived. Server-side fallback doesn't retry that case. *Action: the client retries the request itself and redeems the fallback credit.*

**4. The dashboard credited every answer to `claude-sonnet-5-6`.** The logger took the model from `message_start`. When a fallback happens partway through a stream, that event has already gone out with the requested model's name. *Action: the logger now reads `to.model` from the last `fallback` block.*